**Endpoint for Claude user profiles on Google Cloud?**

*We're on the Anthropic-managed Google Cloud offering, and I need to register our end customers. What address do I call?*

On Google Cloud (Anthropic managed), Create User Profile is a POST to this URL, with your project in the path:

```
https://claude.googleapis.com/v1/projects/$ANTHROPIC_GOOGLE_CLOUD_PROJECT/locations/global/claudeOrganization/invoke/v1/user_profiles
```

The location segment is `global`, and the usual Claude API path, `/v1/user_profiles`, follows `claudeOrganization/invoke`. Your JSON body can stay exactly as it is for api.anthropic.com, with `name` and `metadata` at the top level and the customer's details in `external_user_details`. The `anthropic-version: 2026-10-21` header is also the same. For authentication, the Google Cloud request uses a Google access token from `gcloud` in place of an Anthropic API key.